**Q: We're retiring our `old-reports` plugin, but plenty of people have it installed. Can I switch it off for them without deleting it from the marketplace?**

Yes. In Claude Desktop on 3P, version 20.3155.0 or later, set the marketplace entry's `installationPreference` to `"by_plugin"` and give the plugin the `"not_available"` level. Claude Desktop hides the plugin and stops loading it for users who already have it.

```json
{
  "source": "github",
  "repo": "acme-corp/claude-plugins",
  "installationPreference": "by_plugin",
  "plugins": {
    "old-reports": "not_available",
    "*": "available"
  }
}
```

Match the name and letter case in `marketplace.json`. Update all devices beforehand, because an earlier version ignores the entry, and a device that already has the marketplace keeps `old-reports`.